The operations head at a pediatric practice has finished the admin setup for Claude in Slack: off by default, on in three approved channels, direct messages disabled. She asks whether patient details are now safely out of its view.

Those settings do only part of the job. In Claude Tag, the Claude app that works in Slack channels, settings keep Claude out of unapproved channels and tools, but they don't stop a person from typing protected health information (PHI) where Claude can read it. Claude Tag is not covered by Anthropic's Business Associate Agreement, so two further steps fall to the practice.

First, train everyone in the workspace that patient information never goes in a public channel, in a channel Claude has been added to, or in a tool Claude is connected to. Second, run data loss prevention tooling on the approved channels to catch mistakes.